**Start a Claude Cowork session on one device, continue on another. Possible?**

It is, with Cowork's remote sessions, which Anthropic announced in beta on July 7, 2026. A remote session and its files are saved to your Claude account, so you can pick the session up on any device. You could begin a task in a browser on your laptop, for example, and later open the same session and its files on your phone.

The change came with Claude Cowork's expansion from desktop to web and mobile. Anthropic listed it for Individual accounts and said the Max plan would get it first.